**Where commercial customers find privacy contacts and further details**

A customer of the Anthropic API or Claude for Work may want to raise a privacy-related topic with Anthropic and need to learn how to get in touch. Another may simply want more detail about using a commercial offering than the rules on model training and feedback provide. For both needs, Anthropic points to its Commercial Terms and its Trust Center.